**I expected the requests in my Claude Message Batch to appear nested under the span that created the batch. Instead they float on their own. Did I break context propagation?**

Nothing is broken. When the Claude API processes a request in a Message Batch, it emits an `anthropic.messages.create` OpenTelemetry span that has no parent. In most respects it matches the API's span for an ordinary Messages request, but some attributes are absent: `user.id`, `anthropic.request.service_tier`, and all the request span attributes except `error.type`. Filters built on those attributes won't match batch request spans. To tie the spans back to their batch, use `anthropic.message.batch.id`, which these spans add.